**Q: Shipped an agent update that narrows permissions. I'm done now, yes?**

Not yet. An agent update in Claude Managed Agents (beta) reaches only new sessions, which leaves three places on the old settings:

- **Deployments.** Each deployment pins an agent version, so point each one at the new version.
- **Agents that list this agent.** An agent that names it in the `predefined_agents` (java, php: `predefinedAgents`; csharp, go: `PredefinedAgents`) list of `subagents` or `workflows` keeps the version it pinned until you update that agent too.
- **Existing sessions.** Update each session's tools directly. The session must be `idle`, and the update replaces the whole `tools` array, so send every entry you want to keep.